**Delete Spend Limit (Claude API)**

Delete Spend Limit is an endpoint of the Claude API, listed among the beta organization endpoints in the API reference. Its method and path are `DELETE /v1/organizations/spend_limits/{spend_limit_id}`, and each call deletes one spend limit, the one whose ID appears in the path. What can be deleted depends on the organization type. A Claude Enterprise organization deletes per-user overrides. A Claude Console organization deletes its organization and workspace limits, a capability that is in an early access preview.